**Q: I assumed a capable Claude agent needs a big, sophisticated tool for each kind of request. Is that where the power comes from?**

It comes from combination instead. An agent is Claude working toward a goal with a set of tools, and its strength lies in Claude combining simple tools in unexpected ways. A small set can therefore serve diverse requests. Claude Academy's course on Claude with Google Cloud's Vertex AI shows this with three basic tools: `get_current_datetime`, `add_duration_to_datetime` and `set_reminder`. Each does one simple thing. Used alone or chained, they cover telling the time, finding the weekday 11 days from now, setting a gym reminder for next Wednesday, and calculating when a 90-day warranty expires.